**Q: I run a sales team and want Claude's call briefs and forecasts to follow our process rather than a textbook one. What do I feed it?**

Customize Anthropic's pre-built Sales plugin for Claude by choosing **Edit with Claude** from the plugin's menu, and give it three kinds of input:

- **Connect** your CRM, like HubSpot or Salesforce, and your call-recording tool.
- **Share** your qualification framework, deal stages, and competitive positioning.
- **Reference** proposals and outreach that landed well.

With those in place, the plugin's skills change their output. `/call-prep` produces briefs using your framework and recent call context, and `/forecast` weights pipeline by your stage probabilities. Click **Save plugin** at the end of the session to add the customized version to your account.